**I have an Admin API key for my organization. That should be enough to list a workspace's service accounts through the Claude API, right?**

It is not enough for this call. The beta List Service Account Workspace Members endpoint, `GET /v1/organizations/workspaces/{workspace_id}/service_accounts`, does not accept Admin API keys. It requires an OAuth access token that carries the `org:admin` scope.

You can obtain such a token in two ways: run `ant auth login --scope org:admin`, or use a workload identity federation (WIF) rule. Send the token in the request as `Authorization: Bearer <token>`, in place of the Admin API key you were planning to use.